Seven tools appear in a Claude marketplace listing devoted to company and contact research inside Claude. Contacts are named in `find-and-enrich-contacts-at-company`, `find-and-enrich-list-of-contacts` and `add-contact-data-points`. Two others, `find-and-enrich-company` and `add-company-data-points`, refer to companies alone. The remaining pair, `get-credits-available` and `get-existing-search`, mention credits and an existing search. The listing that carries this set of tools is Clay's.